**The `calculator` tool definition**

`calculator` is the tool defined in the Python Claude Cookbook recipe "Using a calculator tool with Claude" (April 3, 2024). Its definition for the Claude API is a dictionary with three keys: `name`, `description` and `input_schema`. The schema describes an object with a single property, `expression`, which is a string and is listed as required.

```python
{
    "name": "calculator",
    "description": "A simple calculator that performs basic arithmetic operations.",
    "input_schema": {
        "type": "object",
        "properties": {
            "expression": {
                "type": "string",
                "description": "The mathematical expression to evaluate (e.g., '2 + 3 * 4').",
            }
        },
        "required": ["expression"],
    },
}
```